An uploaded file can be examined before Claude stores it. On Enterprise plans, the server that an organization hosts for inference hooks, which already evaluates prompts against policy, is able to look at users' file uploads at that early point too. The capability is called file checks, and because it starts out disabled, an organization has to turn it on.